Key Contacts is a table in the plan generated by the `/onboarding` skill of Anthropic's HR plugin (`human-resources`, in the GitHub repository anthropics/knowledge-work-plugins). It names four people a new hire can turn to and says what each one is for, with bracketed placeholders standing in for the actual names:

```markdown
### Key Contacts
| Person | Role | For What |
|---|---|---|
| [Manager] | Manager | Day-to-day guidance |
| [Buddy] | Onboarding Buddy | Questions, culture, navigation |
| [IT Contact] | IT | Tool access, equipment |
| [HR Contact] | HR | Benefits, policies |
```